**Q: After I create an environment with the Claude API, what comes back? I need to know which fields to store.**

A successful call to the beta endpoint `POST /v1/environments` returns HTTP 200 and an environment object. Its `type` is always `"environment"`, and its `id` starts with `env_`, as in `env_011CZkZ9X2dpNyB7HsEFoRfW`. The other fields are:

- `name` and `description` (`description` is null when unset)
- `config`, either a `cloud` or a `self_hosted` configuration
- `metadata`, your key-value pairs
- `created_at` and `updated_at`, RFC 3339 timestamps
- `archived_at`, a timestamp, or null if the environment is not archived
- `scope`, either `"organization"` or `"account"`

`scope` is optional in the response, so parse it as a field that may be absent. The `id` is the environment's identifier.